**I'm new to the Claude API. Has anyone actually run the same job with prompt caching on and off to see what it saves?**

Anthropic did that on Claude Sonnet 5. Prompt caching lets a request read an already processed prompt prefix at the cache-read price, which is lower than the input price. The test was a triage job over 20 issues, run three times with caching off and three times with it on, on August 19, 2026, with `max_tokens` at 700. A session averaged $3.36 USD without caching and $0.57 USD with it, a saving of 83%. Neither set of requests specified a thinking option, so thinking stayed at the model's default.